**Adaptive thinking default on Claude Sonnet 5**

Adaptive thinking, the mode in which the model's thinking is triggered adaptively instead of through a manual token budget, is on by default for Claude Sonnet 5. A Claude API request that has no `thinking` field runs with it. Claude Sonnet 4.6 behaved differently, running those same requests without thinking. Turning thinking off entirely on Claude Sonnet 5 requires passing this value:

```text
thinking: {type: "disabled"}
```